**Q: I spotted a Vercel entry in the Claude marketplace. Is that something a third party put together, or does it come from Vercel?**

The listing describes it as Vercel's own. The Vercel connector in the Claude marketplace is Vercel MCP, which the listing calls "Vercel's official MCP server" (MCP stands for Model Context Protocol). The entry is titled simply "Vercel" and carries an "Add to Claude" button for adding the connector to Claude. Its one-line summary of what the connector is for reads "Analyze, debug, and manage projects and deployments." You can find the entry at claude.com/marketplace/plugins/vercel-connector.